The cold-start-interview skill belongs to the ip-legal plugin in Anthropic's claude-for-legal GitHub repository, and it runs the setup interview that produces a user's practice profile. It tells Claude to ask the practice-mix question, which asks which IP subject matters the user works in, right after the role question and before anything else. The reason given is that the answer "branches the rest of the interview hard." An IP generalist gets the full interview, while a specialist gets one that lasts 3 minutes.